An online shop tags incoming product listings with a model told not to reason first, which kept the job quick. After the developer switched the model to Claude Sonnet 5.6, every call failed with a 400 error, and trying different effort values did not help.

Claude Sonnet 5.6 rejects a thinking type of `"disabled"` or `"between_tools"` at every effort level, since its adaptive thinking is always on. A developer who used to run with thinking off should drop the `thinking` field from the request (`Thinking` in the C# and Go SDKs) and begin with `low` effort. Effort is the parameter that controls how many tokens Claude spends, thinking included.

```python
# Python SDK: no thinking field is sent
client = anthropic.Anthropic()

response = client.messages.create(
    model="claude-sonnet-5-6",
    max_tokens=4096,
    messages=[{"role": "user", "content": "Tag this listing: oak desk, two drawers."}],
    output_config={"effort": "low"},
)
```